**Q: Since the Files API is marked stable, I figured it also falls under zero data retention. True?**

Those are separate properties, and only the first holds. The Files API is stable on four platforms:

- Claude API
- Claude Platform on AWS
- Claude Models on Google Cloud (Anthropic managed)
- Microsoft Foundry (hosted on Anthropic)

It is not eligible for zero data retention (ZDR). The reason is how the feature works: you upload a file once and reuse it by `file_id` across requests, and the file is retained until it is explicitly deleted or reaches its configured expiration. To remove a file that you no longer need, use the delete operation.